# Creating, getting, updating and deleting a Zoom meeting poll

Four Zoom Meeting endpoints act on an individual poll, and each has its own granular OAuth scope in the Zoom plugin's reference file `granular-scopes.md`. That plugin is a partner-built Claude plugin for Zoom integrations, found in the anthropics/knowledge-work-plugins repository. Creation uses the action word `write`, not "create". The reference gives three forms for each scope below: the bare string, an `:admin` form and a `:master` form.

```
Create a meeting poll   meeting:write:poll
Get a meeting poll      meeting:read:poll
Update a meeting poll   meeting:update:poll
Delete a meeting poll   meeting:delete:poll
```